Surprisingly complex requests do not always need complex tools. In a Claude API application, a few basic tools can be enough when Claude is free to call one after another in whatever combination the request needs. Working out which weekday falls 11 days from now, for example, takes a tool that gets the current date followed by one that adds time to it. This ability to combine simple tools is the main strength of an agent.